A language-tutoring app learns ten minutes into a lesson that the student is a beginner. The developer's workaround is to paste "use simple vocabulary" at the top of every student message, which mixes the app's instructions with the learner's words.

Claude Managed Agents (beta) has a separate event for this. On a model that supports mid-conversation system messages, a `system.message` event gives the agent privileged system-level context. The context applies to the accompanying turn and to all subsequent turns, so the app sends it once. In Python:

```python
client.beta.sessions.events.send(
    session.id,
    events=[
        {
            "type": "system.message",
            "content": [
                {"type": "text", "text": "The student is a beginner. Use simple vocabulary."},
            ],
        },
    ],
)
```

Model support is required: if the agent's primary model lacks mid-conversation system injection, the API rejects the event.